Directions to 600 car parks were rewritten overnight for a parking-finder app, and nine came back without text. The developer knows which nine failed but not why, and has been resubmitting them blind from a Ruby console.

The job was a Message Batch, and its results record the kind of failure. In the Claude Ruby SDK, a failed request has the result type `:errored`. The error's type is nested two levels down, so `error` appears twice in the path: `result.error.error.type`.

```ruby
client.messages.batches.results_streaming(batch.id).each do |entry|
  result = entry.result
  if result.type == :errored
    puts "[#{entry.custom_id}] #{result.error.error.type}"
  end
end
```

`custom_id` ties each error to its car park, which matters because results arrive in any order. The comparison uses the Symbol `:errored`, as the String form never matches.